A developer who administers Claude for a recipe-planning app tries to sign in as an organization admin and is stopped by this message: `This organization doesn't allow signing in without an API key`. The command he ran was `ant auth login --profile admin --admin`.

In the `ant` CLI, the `--admin` flag adds the `org:admin` scope on top of the scopes that a sign-in already requests. When the sign-in fails with that message, the fix is to rerun the commands with `--scope "org:admin"` where `--admin` was:

```bash
unset ANTHROPIC_API_KEY
ant auth login --profile admin --scope "org:admin"
export ANTHROPIC_AUTH_TOKEN=$(ant auth print-credentials \
  --profile admin --access-token)
```

The token from this sign-in can manage the organization, including Workload Identity Federation service accounts, issuers and rules through the Claude Admin API. It cannot call Claude, so he can't test recipe prompts with it.